**`spawn-runner` hooks, `--hook-concurrency` and status 108**

`spawn-runner` hooks on Claude Code's self-hosted runner changed in version 2.1.330 to start while earlier ones are still running. `--hook-concurrency` caps how many do so per orchestrator, with a default of 4. An operator whose hook can't run beside another should set it to 1:

```
--hook-concurrency 1
```

The release also changed checkout hooks: when one exits with status 108, the session's start stops at once and no other runners are tried.